**The fallback model took over and then the turn paused. I should switch `model` to the fallback model's name when I resume, correct?**

No, leave it unchanged. When a Claude API request uses server-side fallback together with Resumable Messages (beta, header `resumption-2026-10-08`), you resume a paused turn with the same `model` and the same `fallbacks` as before.

Whichever model paused is the one that continues the turn. If your original model paused, it carries on. If the fallback model was the one that paused, the fallback model carries on, even though `model` still names your original choice.